**Saying which file and which problem: a textbook passage**

An editing session with Claude's text editor tool starts from the words a person types. The tool, `str_replace_based_edit_tool` (type `text_editor_20250728` for Claude 4 and later models, such as `claude-opus-5-6`), lets Claude view and modify text files through commands that the application carries out. A request to fix or modify code should name the files to examine or the issues to address, because clear context helps Claude identify the right files and make appropriate changes.

Compare two requests. "Can you fix my code?" names neither a file nor a symptom. "There's a syntax error in my primes.py file that prevents it from running. Can you fix it?" supplies both, and it is the better prompt.

Location deserves the same care. When the work spans multiple files, or files in different directories, the path should be spelled out. "Review my helper file" leaves the target open, whereas "Can you check my utils/helpers.py file for any performance issues?" gives the directory, the file name and the concern.

The application still has to handle a path that leads nowhere. If Claude tries to view or modify a file that doesn't exist, the application answers the call with a `tool_result` block, the structure that returns a tool's outcome to Claude. Its `content` holds a message such as "Error: File not found", and it sets `"is_error": true`.

A well-aimed prompt does not end the job either. Once Claude has changed a file, the change should be verified by running tests or by checking that the code still works as expected.